Live artifacts are the older kind of artifact in Claude Cowork, created before August 19, 2026. They work on desktop only and aren't supported on web or mobile. Artifacts created on August 19, 2026 or later have no such restriction and work on desktop, web, and mobile. This comparison covers Cowork tasks that run in the cloud.